Hedge funds, asset managers and allocators are the three audiences named for one investment platform on the Claude marketplace. Its stated purpose is to take market data, index data and portfolio data and turn them into decisions, with institutional analytics for risk, performance and factors gathered in a single place. The platform making this claim is Omega Point, which describes itself as an AI-native investment intelligence platform.